**`usage.iterations` and context window size**

`usage.iterations` in the beta Messages API breaks token usage down per iteration. Calculate context window size from the last `message` entry. Never use a `compaction` entry for this, even if it comes last: it counts only the summarizing request, so closing a ~200k-token context can report just a few thousand tokens. Compaction tokens are also excluded from the top-level `usage` fields. Under an input-token trigger (the default, 150,000 tokens unless configured otherwise), every `compaction` entry closes a context that reached at least that threshold, possibly more by the final iteration's output and tool results.

```python
last = [it for it in usage["iterations"] if it["type"] == "message"][-1]
```